**How should federation rules map to Anthropic service accounts as we onboard more Idira SWA workloads?**

Use one rule for each Anthropic service account. In Workload Identity Federation, a federation rule matches a workload's SPIFFE ID from Idira Secure Workload Access (SWA) and names the service account that the workload acts as when it calls the Claude API. That account is set in the rule's `target`:

```json
"target": {
  "type": "service_account",
  "service_account_id": "svac_..."
}
```

To add a workload that needs different access, such as a nightly batch job beside your main API service, create both a new rule and a new service account for it. Each rule then stays as narrow as possible.